`output_config.effort` defaults to `high` on Claude Opus 5. That default is also what the `claude-api` Agent Skill recommends as a starting point when `/claude-api migrate` moves a codebase to Claude Opus 5. The recommendation comes from effort calibration, the part of the migration that suggests an initial effort value suited to the target model.